**We're switching hosting options for Claude in Microsoft Foundry, and the infra team asks whether the new deployment goes in our current resource or a fresh one. What differs for the app?**

Either placement is allowed when you move between Hosted on Azure and Hosted on Anthropic; the difference is how much configuration you touch.

- **Existing Foundry resource:** The endpoint URL and authentication stay as they are. The only change is the new deployment name in the `model` parameter.
- **New Foundry resource:** Besides changing `model`, you must update the application's endpoint and credentials to point at the new resource. In the Python SDK, the resource name is the `resource` argument of `AnthropicFoundry`.

In both cases, delete the old deployment once traffic has moved.